Every new session in a language-tutoring app triggers a home-made alert reading "zero cached tokens," and the developer has started hunting for a bug. Nothing is broken. The app uses cache diagnostics on Claude's Messages API, which compares a request with an earlier one to explain prompt cache misses, and a session's opening request has no earlier one. It opts in with this value:

```json
{"diagnostics": {"previous_message_id": null}}
```

With `previous_message_id` set to `null`, the response's `diagnostics` field is always `null`. A zero in `usage.cache_read_input_tokens` is also normal at that point, since the first turn writes the cache and does not read from it. The developer should skip the alert for turn one and begin checking on the second turn, when the request passes the first response's `id`.